While rewriting a marina's berth-booking worker from PHP into Rust, a developer reaches the lines that hunt for the text block and call `json_decode()`. She wonders how to reproduce them.

She can skip both steps. The worker uses structured outputs, the Claude API feature that makes a response follow a JSON schema passed in `output_config`. The Claude Rust SDK gives the response a `parse_output()` method that parses the structured output, so no manual search or decoding is needed. Annotating the variable as `serde_json::Value` yields a general JSON value.

```rust
use serde_json::Value;

let response = client.messages().create(params).await?;
let booking: Value = response.parse_output()?;
println!("{booking:#}");
```

In this snippet, `client` comes from `Client::from_env()?`. The `params` value was built with `MessageCreateParams::builder()`, using `Model::ClaudeOpus5_6` and `.output_config(OutputConfig::new().format(format))`, where `format` is the `JsonOutputFormat` holding the booking schema.